"AI with Claude on AWS: From Code to Orchestration" is a session from Code with Claude. Its description gave it a length of 45 minutes and set out three things for participants to do. They would first set up Claude Code in Amazon Bedrock. Next they would teach Claude Code their team's conventions using CLAUDE.md. Finally they would turn their everyday workflows into reusable agent skills. A recording of the session was offered for viewing.